A business analyst is helping compare AI assistants. His days involve long technical documents, lengthy reports and questions with no quick answer, so he wants to know what another company noticed when it judged quality on that sort of work.

Anthropic's case study of Jamf describes what set Claude apart when Jamf evaluated several enterprise AI platforms. Claude stood out for the quality and nuance of its responses on the tasks Jamf cared about most: complex analytical work, long-form drafting and situations requiring careful reasoning. The context window also proved significant for use cases involving large documents and technical content. These are findings from Jamf's own evaluation, which led it to choose Claude Enterprise. The case study does not name the Claude model version, so the analyst should treat them as Jamf's report.